**Fixed token or OAuth with refresh in Claude Managed Agents vaults**

Some services accept a fixed bearer token, while others require a full OAuth flow with refresh. A credential stored in a Claude Managed Agents vault, the per-user credential container, can take either form. You don't switch to a different argument for OAuth: in the Python SDK, whichever form the service needs is supplied to `client.beta.vaults.credentials.create` through the same parameter, `auth=`.